**What test do I apply to decide whether a finding goes at the top or the bottom of an audit report for a Claude API eval?**

Look at its effect on conclusions. Findings likely to make the numbers actively misleading lead the report. Examples are reachable ground truth, a train/test split selected by score, a non-deterministic judge, and infrastructure errors scored as failures. Findings that add noise or limit how far the results generalise, without flipping conclusions, come afterwards. So for each item, ask whether it could leave the eval's owner with a wrong conclusion about which model, prompt or configuration is better. Keep the list short as well, limited to the handful of things that matter for the decision being made.